`claude-haiku-4-5@20251001` and `anthropic[vertex]<1` are the model and package versions pinned for the whole Claude Academy course "Claude with Google Cloud's Vertex AI". The first is the Claude model ID on Vertex AI. The second installs the Anthropic Python SDK with Vertex AI support at a version below 1:

```bash
%pip install "anthropic[vertex]<1"
```

```python
model = "claude-haiku-4-5@20251001"
```

Both should be kept from the first lesson to the last. Newer models and package versions reject settings that the later lessons teach, such as temperature and prefilled assistant messages.